Priya maintains an internal agent for a logistics company. It began with three integrations and now connects to dozens. Replies arrive more slowly, token usage keeps climbing, and the answers are getting worse. Her agent is a Model Context Protocol (MCP) host, the application that connects a model to MCP servers and their tools, and her symptoms match a known scaling failure.

When a host gains hundreds or thousands of tools, loading every tool definition into the model's context window upfront wastes tokens, increases latency and degrades model performance. A second habit compounds the damage: passing large intermediate results through the model between sequential tool calls. Priya should look at both. MCP's client best practices address them with two patterns: progressive discovery, which governs when definitions enter context, and programmatic tool calling, which governs how tools get invoked.